Picture a Claude API prompt for writing recipe introductions in which every sample happens to describe a dessert and begin with a question. The developer intended neither trait as a rule, yet current Claude models, such as Claude 4.6 and later or Claude Haiku 4.5, may pick up such shared traits when samples barely vary. Mixing in different dishes, different openings and a few edge cases guards against this. The quality being added is diversity, one of the requirements for good few-shot examples.